**Q: Lokalise acceptance rate with Claude. What was the number?**

It was 82.6%. The Lokalise case study on claude.com reports that Lokalise, a localization platform, achieved an 82.6% AI suggestion acceptance rate with Claude 3.5 Sonnet, outperforming other frontier models. For context, Claude generates AI translation suggestions in Lokalise's Expert Editor, where translators can accept, modify or reject each one. The figure belongs to Claude 3.5 Sonnet specifically and to Lokalise's own platform, as reported in the case study. It is one of the two headline numbers there, alongside 80% cost savings compared to traditional translation methods.